**I heard Claude Code keeps my AWS credentials in memory when it talks to Amazon Bedrock. If they get rejected mid-session, will it keep sending the same bad ones until the cache timer runs out?**

It won't. Claude Code does cache the credentials it resolves from the AWS default credential provider chain, normally until five minutes before expiry, or for one hour if they have no expiration. But when the API responds with a credential error, Claude Code throws the cached credentials away, and the retry resolves fresh ones from the chain. This behavior concerns credentials that come from the chain; an Amazon Bedrock API key bypasses the chain and isn't part of the cache.